**Is there any point to Inference hooks if we never intend to deny anything?**

Yes, two uses need no blocking. With Inference hooks, Anthropic calls your Claude Enterprise organization's AI security server with the conversation transcript for each governed request, and the server can simply record what arrives.

The first use is real-time transcript archival: store each transcript as it comes in and always return `allow`.

```json
{"action": "allow"}
```

That gives you a push-based alternative to polling the Compliance API, where you call Anthropic's API to retrieve records after the fact. The second is prompt telemetry, which measures how your organization uses Claude at the moment of use.